Some generative AI projects call for an agent that carries out tasks using a company's enterprise systems and data sources. Developers can build that kind of agent with Amazon Bedrock. The service, which is fully managed and provides Anthropic's Claude models among its foundation models, counts task-executing agents connected to enterprise systems and data as one of the things it can be used to create.